During code review at a music-streaming startup, Noor spots a teammate's Rust chatbot storing conversation turns as untyped JSON lists. She is about to request a proper enum for the content.

The untyped design is deliberate. It comes from the Rust version of the Model Context Protocol (MCP) tutorial "Build an MCP client" (docs version 2026-07-28), which models one Messages API turn like this:

```rust
#[derive(Serialize, Clone)]
struct Message {
    role: &'static str,
    content: Vec<Value>,
}
```

`role` is `"user"` or `"assistant"`, set by the constructors `Message::user` and `Message::assistant`. `content` holds raw `serde_json::Value` blocks. The tutorial's model, `claude-haiku-5-5`, may think before answering, and an assistant turn has to go back to the API unchanged on the next request, with any thinking block and its `signature` intact. A narrower type such as Noor's enum would drop whatever fields it does not model.